An IT administrator at a furniture retailer has forty store channels in Slack and wants Claude available in each without clicking through a settings screen forty times. A script can do it with the Claude API's Set Up Slack Channel endpoint, one of the beta organization endpoints. The call is `POST /v1/organizations/claude_tag/slack_channels`; it sets one Slack channel up for Claude Tag and returns that channel along with its identifier, which starts with `slch_`. Two headers are optional: `anthropic-version` and `anthropic-beta`. For each store channel, the administrator's script sends a body such as this:

```json
{
  "slack": {
    "channel_id": "C0456EFGH",
    "workspace_id": "T0123ABCD"
  }
}
```

The script loops over the forty channels and records the `id` returned for each one.